To read a federation rule's audience, claims, condition or subject prefix from a Claude API listing, look one level below the rule's top-level fields. The sample response for List Federation Rules (`GET /v1/organizations/federation_rules`) groups `audience`, `condition`, `subject_prefix` and `claims`, a map of string values such as `{"foo": "string"}`, inside one nested object. That object is named `match`, so the audience is at `match.audience`.